While reconciling API spend for a travel-booking assistant, Tomás finds a retry that carried a `fallback_credit_token` and was answered, yet was charged as usual. He wonders whether the credit will be applied to that call later.

It will not. In the beta Messages API (`POST /v1/messages`), a redeemed fallback credit bills the retry as if the conversation had been on the retry model all along. His response instead showed `usage.fallback_credit.status` with type `not_applied` and reason `variant_fields_present`. In that case the best-effort retry that was served has already been billed at normal price, and nothing redeems retroactively.

A new request can still redeem the credit. If the application removes the fields listed in `remove_to_redeem` and re-sends inside the token's five-minute window, the corrected request can redeem it. Tomás asks the developers to make that re-send automatic, since a monthly review comes far too late.